**`Can't restart while Remote Control is connected`**

This Claude Code command-line error means that a restart was refused because Remote Control has an active connection. The full text includes the workaround:

```
Can't restart while Remote Control is connected. To use the installed version, exit and start Claude Code again, then run /resume.
```

Follow the steps in that order: exit Claude Code, launch it again, and run the `/resume` command once it has started.